An account's email address is permanent: once the account exists, you can't switch it to another address. That matters to anyone who intends to apply on behalf of a company, because the application should come from an account on the organization's email domain, if applicable. Choose the right address when you create the account rather than expecting to fix it afterward. This guidance is part of preparing a Cyber Verification Program (CVP) application for Claude, whichever access tier is requested.